The Claude Agent integration was JetBrains' first step toward an open AI ecosystem within its IDEs. JetBrains described what it intends to follow: "Developers will have the freedom to work with various agents, all seamlessly integrated into their IDE. No extra plugins to install. No extra subscriptions to manage." The company called the integration "just the beginning of opening up our AI ecosystem."